**`$server-migrate`**

`$server-migrate` names the Kubernetes Job that runs the database migration for self-hosted Claude Managed Agents, where `$server` holds the server Deployment's name. Set the variable, then read the Job's log and status in that same terminal:

```bash
server=$(kubectl -n cma-server get deployment -l anthropic.com/role=server -o jsonpath='{.items[*].metadata.name}')
kubectl -n cma-server logs job/$server-migrate
kubectl -n cma-server get job $server-migrate
```

The log can disappear when the Job stops retrying. During an upgrade or a rollback, read it while `helm upgrade` is still waiting.